Sorting unlabeled secrets for a self-hosted Claude Managed Agents worker is mostly a matter of reading prefixes. A string that opens with `whsec_` verifies webhook signatures and goes in `ANTHROPIC_WEBHOOK_SIGNING_KEY`. One that opens with `sk-ant-oat01-` is the environment key, held in `ANTHROPIC_ENVIRONMENT_KEY`. The remaining value differs for every session and arrives from Anthropic attached to the claimed work item; that is the work-item `secret`, known in the sandbox as `ANTHROPIC_WORK_SECRET`.